"I can't share a conversation" is one of the questions a Claude Enterprise helpdesk is likely to get about unified Claude, where chat and Cowork are a single experience. If the conversation used its sandbox, sharing depends on a pair of Organization settings, and a single disabled one blocks it. The helpdesk confirms that Share cloud sessions is on and that Share chats is on too.